Priya's team builds a scheduling tool and submitted its connector to the Claude directory two weeks ago. She has been keeping a spreadsheet with columns for "review status," "is it working," and "text we want to change," and filling it in by guesswork.

Her organization already has a place for all three. Organizations that submit a connector to the Claude directory get a submissions dashboard in the developer portal at claude.ai/directory/manage. It is meant for connector authors who have already submitted. From there Priya can track the submission through review, monitor the health and usage of the server once it's published, and edit the directory listing. The dashboard covers directory-listed remote MCP servers and shows only her own organization's submissions.